**Worked example: three translations in one Claude message batch (C#)**

Suppose a small app needs the phrase "Good morning" in French, German and Spanish. The Message Batches API accepts the three prompts together as one batch, and the Anthropic C# SDK exposes that API as `client.Messages.Batches` on an `AnthropicClient`.

The file opens with six `using` directives. Three come from .NET and three come from the SDK.

```csharp
using System;
using System.Linq;
using System.Threading.Tasks;
using Anthropic;
using Anthropic.Models.Messages;
using Anthropic.Models.Messages.Batches;

AnthropicClient client = new();

var batch = await client.Messages.Batches.Create(new BatchCreateParams
{
    Requests =
    [
        new() { CustomID = "fr", Params = new() { Model = "claude-opus-5-6", MaxTokens = 1024,
            Messages = [new UserMessageParam { Content = "Translate 'Good morning' into French." }] } },
        new() { CustomID = "de", Params = new() { Model = "claude-opus-5-6", MaxTokens = 1024,
            Messages = [new UserMessageParam { Content = "Translate 'Good morning' into German." }] } },
        new() { CustomID = "es", Params = new() { Model = "claude-opus-5-6", MaxTokens = 1024,
            Messages = [new UserMessageParam { Content = "Translate 'Good morning' into Spanish." }] } },
    ],
});
```

`Create` takes a `BatchCreateParams` object, and its `Requests` collection lists the individual requests. Every entry has two parts. `Params` carries the message parameters, here `Model`, `MaxTokens` and `Messages`. `CustomID` is a label that the developer picks, here a language code.

The labels matter once the batch is done. The requests went in as French, German, Spanish, but `client.Messages.Batches.ResultsStreaming(batch.ID)` may return the results in any order, so the first item could be the Spanish one. Each result item repeats its request's label as `item.CustomID`. The app therefore files a translation under `"fr"`, `"de"` or `"es"` by reading that property and ignores the position in which the item arrived.